Extended thinking on Claude Platform is the thinking type `"enabled"`, in which a request sets a fixed thinking budget through `budget_tokens`. It is a deprecated setting intended for earlier Claude models, and its remaining use is on models where adaptive thinking isn't available, such as Claude Opus 4.5 and Claude Haiku 4.5. The migration path for requests that set `budget_tokens` is to move them to adaptive thinking and effort.